**Why OpenSSH tools run while Claude Desktop uses its own SSH client**

Evaluating a user's SSH configuration, looking up host keys, and running the terminal of an SSH remote session are tasks that Claude Desktop gives to the OpenSSH tools on the device. This continues even when the app's built-in SSH client is the one that connects to the host. An administrator should therefore expect those tools to run after setting `sshTransport` to `builtin` in Claude Desktop 1.52386.0 or later.